It is late, an agent integration is misbehaving, and Sam, the on-call engineer, wants to see the team's vaults from a terminal without installing anything. He has curl and an API key stored in the environment variable `ANTHROPIC_API_KEY`.

One command against the Claude API does it, using the beta List Vaults endpoint, `GET /v1/vaults`:

```bash
curl https://api.anthropic.com/v1/vaults \
    -H 'anthropic-version: 2026-10-21' \
    -H 'anthropic-beta: managed-agents-2026-04-01' \
    -H "Authorization: Bearer $ANTHROPIC_API_KEY"
```

The first header names the API version, the second names the beta `managed-agents-2026-04-01`, and the third carries the key as a bearer token. With no query parameters, Sam receives the first page: up to 20 vaults, newest first, with archived vaults left out.